**QuickDesign skill: suppression lines in multi-segment Seedance videos**

The QuickDesign skill, part of the anthropics/claude-plugins-community repository, says that a Seedance 2.0 reference-to-video (R2V) project built from multiple segments needs both suppression lines in every segment's prompt:

```
No music score. No subtitles or on-screen text.
```

Its stated reason concerns `--reference-audio`, the option used for voice continuity between segments. That continuity does not carry the music and subtitle suppression from one segment to the next, so each prompt must state the two lines again.